Async tools can't be used in Claude's Message Batches API. The restriction covers two things: the wait tool, and a `status` on a `tool_result`. Tools in general do work in a batch, which is a group of Messages API requests processed asynchronously through `POST /v1/messages/batches`, so the limit concerns async tools specifically. The fact that the batch itself runs asynchronously does not make async tools available to its requests.